Looking over a migration budget, a startup's finance-minded cofounder asks why the same batch of translation decisions gets checked twice. The gap inventory prompt in Anthropic's Claude Code Migration Kit acknowledges the cost directly: "Two reviewers per batch double the spend." These are the skeptic reviewers, agents that attack the proposed entries in the gap inventory, the table of translation answers for cases the rulebook's defaults won't cover. Alongside the cost, the prompt reports what the spending bought in an earlier run. In Run 1, recorded in RUN-NOTES, the skeptic round found seven evidence defects in twenty otherwise-confirmed rows. That is the kit's own figure from one run, and it gives the cofounder something concrete to weigh against the doubled reviewer spend.